# Code review: a setup script for the Claude desktop app on Ubuntu

A teammate proposes this script for installing the Claude desktop app for Linux (beta) on fresh workstations:

```bash
sudo curl -fsSLo /usr/share/keyrings/claude-desktop-archive-keyring.asc https://downloads.claude.ai/claude-desktop/key.asc
echo "deb [arch=amd64,arm64 signed-by=/usr/share/keyrings/claude-desktop-archive-keyring.asc] https://downloads.claude.ai/claude-desktop/apt/stable stable main" | sudo tee /etc/apt/sources.list.d/claude-desktop.list
sudo apt update
sudo apt install --no-install-recommends claude-desktop
```

**Keep the repository line.** It correctly writes Anthropic's apt repository to `/etc/apt/sources.list.d/claude-desktop.list`, so updates will come through normal package updates.

**Add the missing tools.** Fresh Ubuntu and Debian installs may lack `curl` and `gpg`. Running `sudo apt install curl gnupg` first resolves `command not found` for either.

**Verify the key before registering the repository.** Insert this after the download:

```bash
gpg --show-keys /usr/share/keyrings/claude-desktop-archive-keyring.asc
```

Anthropic's key shows one fingerprint and no other: `31DDDE24DDFAB679F42D7BD2BAA929FF1A7ECACE`. Output of `No such file or directory` or `no valid OpenPGP data found` points to a failed download or wrong content, so check that `downloads.claude.ai` is reachable, download again, and repeat the check. Output of `Permission denied` means a root-only file. Since apt reads the key as a non-root user, `apt update` would fail with `is not signed`. Run `sudo chmod a+r /usr/share/keyrings/claude-desktop-archive-keyring.asc` and repeat the check.

**Drop `--no-install-recommends` if people need Cowork.** Cowork, the app's area for longer agentic work, needs QEMU and UEFI firmware packages, which `apt install claude-desktop` adds as recommended packages. With the flag, or on a minimal image that skips recommended packages, users see "Cowork requires QEMU" along with the `apt install` command to run.